**Subscribing to upstream events over MCP**

Poll, push and webhook are the three ways in which a Model Context Protocol (MCP) client can receive upstream events that it has subscribed to. The official extension that provides this is Events, with the identifier `io.modelcontextprotocol/events`. It is opt-in for both client and server. In the community-maintained Extension Support Matrix, an entry that names delivery modes means the client supports only those modes, while a check mark means it supports all three.